`RemoveTools` and `RemoveToolsByNames` withdraw tools from a running conversation in the Anthropic Go SDK tool runner, with the `inline-tools-2026-09-15` beta set by the caller. Inside the runner they apply immediately. Any call to a removed tool gets the "not found" error result, and that includes a call in the message the loop has just delivered. A call that is already executing is not interrupted. The removal lasts until the tool is passed to `AddTools` again. For a server tool, removal does nothing more than tell the model.

```go
runner.RemoveTools(dbQueryTool)
// or, by name: runner.RemoveToolsByNames("db_query")
```